**Q: With Zoom Meeting SDK local recording, I believe the saved file's path shows up in the callback for finished MP4 conversion. True?**

True. Two callbacks on `IMeetingRecordingCtrlEvent` track a local recording's conversion to MP4. `onRecording2MP4Processing(int iPercentage)` reports progress as a percentage, and `onRecording2MP4Done(bool bsuccess, int iResult, const zchar_t* szPath)` reports completion. On success, `szPath` holds the path of the saved file; on failure, `iResult` is the error code. The Windows example in the Zoom plugin for Claude branches on `bsuccess` and prints the path with `std::wcout`:

```cpp
void MeetingRecordingCtrlEventListener::onRecording2MP4Done(
    bool bsuccess,
    int iResult,
    const zchar_t* szPath
) {
    if (bsuccess) {
        std::wcout << L"Recording saved to: " << szPath << std::endl;
    } else {
        std::cerr << "Recording conversion failed with error: " << iResult << std::endl;
    }
}
```